A freelance developer has built a live music-lesson app on the Zoom Video SDK. The studio owner writes, "Can we record the lessons?" The developer's first instinct is to look up how Zoom Meetings handle cloud recordings and copy that approach.

The cloud recording note in the Zoom plugin, a partner-built Claude plugin in Anthropic's knowledge-work-plugins repository, gives two reasons to pause. It says that Video SDK sessions have a different lifecycle from Zoom Meetings, whose cloud recordings are managed via Meeting product settings and REST APIs. It also says that some "recording" requests are actually "I want media output". Only some requests fit that description, so the developer does not assume either meaning. Before writing any code, the developer asks the owner whether a Meeting-style cloud recording is wanted or whether the need is media output from the Video SDK session.